**Q: Since Claude is driving it, I figured Orshot would give me a slightly different image each time I render the same thing. Is that how it behaves?**

Not according to Orshot. Its listing in the Claude marketplace says: "Rendering is deterministic template rendering: your template plus your data produces the same output every time." Deterministic here means that identical inputs give an identical result. The two inputs are the template, which is the reusable design, and the data you supply to fill it. If you render an invoice template twice with the same data through the Orshot connector, Orshot's claim is that the two outputs match.